# Change request: open a network path for sandbox tracing

**Requested change.** Allow network traffic from our Managed Agents self-hosted sandbox to the OpenTelemetry Collector.

**Reason.** In a self-hosted sandbox, our own infrastructure runs the agent's tools. The Claude API therefore doesn't produce spans for those tools, and the Anthropic SDK produces them in its place. Getting them takes two steps. The application team sets up SDK tracing in the process that runs the environment worker, covering installation, tracer provider, exporter, and options. The network team permits traffic from the sandbox to the Collector, or directly to the observability platform.

**Expected result.** The environment worker, which does this tracing in the Python, TypeScript, and Go SDKs, emits one `anthropic.environment.work` span per work item. Under it are a span for each tool that the worker runs and a span for each request that it sends. For a request that delivers a tool result, the API's span nests under the SDK's span.

**How to verify.** Run one work item and open its trace. A request listed twice doesn't indicate a fault, since a request's SDK span and API span carry the same name. Span kind or `service.name` separates them. A real duplicate occurs when another library also traces the SDK, and the fix is to disable one of the two.

**If nothing arrives after the change.** Before reopening this request, the application team should rule out three causes in the worker process:

- The tracer provider, which creates spans and passes them to the exporter, was registered after the first call.
- The SDK wasn't installed or upgraded as the tracing setup requires.
- `ANTHROPIC_OPEN_TELEMETRY` is set to `false`.